**Q: What should we look at when deciding how serious a vulnerability finding is?**

Anthropic's guide "Using LLMs to secure source code" rates each finding, after deduplication, on six criteria:

- **Reachability:** can an attacker reach the code from a real entry point, or only from internal code and endpoints?
- **Attacker control:** does untrusted input reach the sink (where it gets used) intact, or is it sanitized or constrained upstream?
- **Preconditions:** does triggering need a non-default setting, a specific feature flag or a narrow time window?
- **Authentication:** can an unauthenticated attacker trigger it, or is a logged-in user or admin required?
- **Read vs. write:** can the attacker only read data, or also modify it?
- **Blast radius:** one user or all users, one tenant or the platform, userland or the kernel?